An operations analyst finds that her dashboard counted trial purchases by developers and orders placed by staff, which inflated the totals. The example skill from `data-context-extractor`, in the `data` plugin of Anthropic's repository anthropics/knowledge-work-plugins, handles this with a Standard Filters section of copy-paste SQL `WHERE` clauses. Its instruction is "Always apply these filters unless explicitly told otherwise". For the fictional company ShopCo the clauses are:

```sql
-- Exclude test and internal orders
WHERE order_status != 'TEST'
  AND customer_type != 'INTERNAL'
  AND is_employee_order = FALSE

-- Exclude cancelled orders for revenue metrics
  AND order_status NOT IN ('CANCELLED', 'FRAUDULENT')
```

The first three conditions remove test, internal and employee orders. The last one removes cancelled and fraudulent orders and is marked for revenue metrics. The column names are ShopCo's, so she would write the equivalents for her own tables.